# Code review: detaching a workspace from a federation rule (Go)

This change uses the beta federation services of the Anthropic Go SDK (anthropic-sdk-go). The submitted code:

```go
var page *pagination.Page[anthropic.BetaFederationRuleWorkspace]
page, err = client.Beta.Organization.Federation.Rules.Workspaces.List(ctx, federationRuleID, listParams)

_, err = client.Beta.Organization.Federation.Rules.Workspaces.Remove(ctx, federationRuleID, removeParams)

rule, err := client.Beta.Organization.Federation.Rules.Get(ctx, federationRuleID)
```

**Wrong page type.** `*pagination.Page[...]` is what `client.Beta.Organization.APIKeys.List` returns for GET /v1/organizations/api_keys. The list methods for rule workspaces, federation rules, federation issuers and external keys all return `*pagination.PageCursor[...]`. The `List` arguments themselves are right: it takes the rule ID and `anthropic.BetaOrganizationFederationRuleWorkspaceListParams`, and it calls GET /v1/organizations/federation_rules/{federation_rule_id}/workspaces.

**Wrong ID for `Remove`.** `List` and `Add` take the federation rule ID. (`Add` posts to the same workspaces path with `anthropic.BetaOrganizationFederationRuleWorkspaceAddParams` and returns `*anthropic.BetaFederationRuleWorkspace`.) `Remove` breaks that pattern, since its string argument is the workspace ID. It calls DELETE /v1/organizations/federation_rules/{federation_rule_id}/workspaces/{workspace_id} and returns `*anthropic.BetaOrganizationFederationRuleWorkspaceRemoveResponse`. Both IDs are strings, so the compiler accepts the mix-up.

**Missing params on `Get`.** On `Federation.Rules`, the methods `Get`, `Update` and `Archive` each require a struct after `federationRuleID`: `BetaOrganizationFederationRuleGetParams`, `BetaOrganizationFederationRuleUpdateParams` or `BetaOrganizationFederationRuleArchiveParams`. They map to GET and POST on /v1/organizations/federation_rules/{federation_rule_id} and to POST on its /archive subpath, and each returns `*anthropic.BetaFederationRule`.

Suggested revision:

```go
var page *pagination.PageCursor[anthropic.BetaFederationRuleWorkspace]
page, err = client.Beta.Organization.Federation.Rules.Workspaces.List(ctx, federationRuleID, listParams)

// removeParams is an anthropic.BetaOrganizationFederationRuleWorkspaceRemoveParams
_, err = client.Beta.Organization.Federation.Rules.Workspaces.Remove(ctx, workspaceID, removeParams)

var getParams anthropic.BetaOrganizationFederationRuleGetParams
rule, err := client.Beta.Organization.Federation.Rules.Get(ctx, federationRuleID, getParams)
```